The figures 313 and 315 identify a group of three retired Claude models. They are the token counts of the automatically included tool use system prompt for requests with at least one tool, 313 for a `tool_choice` of `auto` or `none` and 315 for `any` or `tool`. Claude Models on Google Cloud (Google managed) is an exception to the retirement for the whole group: Claude Opus 4.1, Claude Opus 4 and Claude Sonnet 4. Bedrock is a further exception for Claude Opus 4.1 only.